# Code review: saving a session ID in a V2 project

A pull request touches a service pinned to TypeScript Agent SDK 0.2.x. It uses the V2 session API, which version 0.3.142 removed. The submitted code:

```typescript
const session = unstable_v2_createSession({ model: "claude-opus-4-7" });
await session.send("Remember this number: 42");
for await (const msg of session.stream()) {
  console.log(msg);
}
```

**Comment 1: the ID is never stored.** The service is meant to resume this conversation later. The V2 sequence for that is create, `send()`, record `msg.session_id` during the `stream()` loop, `close()`, and afterwards give the ID to `unstable_v2_resumeSession`. The third step is missing.

**Comment 2: the session is never closed.** A session declared with `const` needs an explicit `session.close()` after use. Declaring it with `await using session = ...` would close it automatically at block exit, but that syntax requires TypeScript 5.2+. This repository is on an older compiler, so manual cleanup is the right choice.

**Comment 3: raw messages are logged.** For readable output, ignore anything whose `type` isn't `"assistant"`, then join the text blocks. The helper below also works on messages from `query()`, so it survives a migration.

```typescript
import {
  unstable_v2_createSession,
  type SDKMessage
} from "@anthropic-ai/claude-agent-sdk";

function getAssistantText(msg: SDKMessage): string | null {
  if (msg.type !== "assistant") return null;
  return msg.message.content
    .filter((block) => block.type === "text")
    .map((block) => block.text)
    .join("");
}

const session = unstable_v2_createSession({ model: "claude-opus-4-7" });
await session.send("Remember this number: 42");

let sessionId: string | undefined;
for await (const msg of session.stream()) {
  sessionId = msg.session_id;
  const text = getAssistantText(msg);
  if (text) console.log(text);
}
session.close();
```

**Comment 4: typing.** The `SDKSession` has four members: the read-only string `sessionId`, `send()`, `stream()` and `close()`. `send()` accepts a `string` or an `SDKUserMessage` and returns `Promise<void>`, `stream()` returns `AsyncGenerator<SDKMessage, void>`, and `close()` returns `void`, which is why only `send()` is awaited directly.